**How to run the chief of staff agent with a single call (Claude Agent SDK, Python)**

The Claude Cookbook notebook "The chief of staff agent", published September 12, 2025, wraps its agent loop in `agent.py` inside the `chief_of_staff_agent` directory. The notebook is configured for Claude Opus 5.5 (`claude-opus-5-5`). The system prompt, max turns, allowed tools and working directory are set in that agent file, so a run needs only a prompt and a few options.

```python
from utils.agent_visualizer import reset_activity_context, visualize_conversation
from chief_of_staff_agent.agent import send_query

reset_activity_context()
result, messages = await send_query(
    "/budget-impact hiring 3 senior engineers. Save your insights by updating the 'hiring_decision.md' file in /output_reports or creating a new file there",
    # permission_mode="plan", # Enable this to use planning mode
    output_style="executive",
)
visualize_conversation(messages)
```

1. Import `send_query` from `chief_of_staff_agent.agent`. It accepts four parameters: `prompt`, `continue_conversation`, `permission_mode` and `output_style`.
2. Start the prompt with `/budget-impact`, a custom slash command (a shortcut that expands to a full prompt).
3. Pick an audience. `output_style="executive"` selects a custom output style, one of those defined in `chief_of_staff_agent/.claude/output-styles`, which shape how the agent communicates with a given reader.
4. Decide whether you want to approve a plan first. Plan mode makes the agent propose a plan for your approval before it takes any action. The `permission_mode="plan"` line ships commented out, so the agent goes straight to work until you remove the `#`.
5. Review what happened. `send_query()` returns both a result and the list of messages. Passing the messages to `visualize_conversation()`, a helper from the notebook's own `utils.agent_visualizer` module, renders the conversation timeline as HTML.